**The six renamed keys in Claude Desktop on 3P**

Six managed-configuration keys for Claude Desktop on 3P (third-party deployments) got new names in version 19.28495.0. Each current name replaces an earlier one that begins with `cowork`:

| Current name | Earlier name |
| - | - |
| `allowedEgressHosts` | `coworkEgressAllowedHosts` |
| `taskSessionRetentionDays` | `coworkSessionRetentionDays` |
| `workspaceVmDiskSizeGB` | `coworkVmDiskSizeGB` |
| `workspaceVmIpv6Enabled` | `coworkVmIpv6Enabled` |
| `workspaceVmEdrPackagePath` | `coworkEDRIntegration` |
| `workspaceVmEdrVendorId` | `coworkEDRIntegrationVendor` |

Versions before 19.28495.0 need the names in the right-hand column, while later versions read either one.